A hotel group's pricing assistant finished a competitor rate scan, tried to hand Claude the numbers, and received `thread_not_found`. The developer's stopgap tells the revenue manager to start over, and the scan is thrown away.

The result can still be delivered. The assistant uses async tools on a Claude Messages API message thread (beta), and a result rejected on a continue request goes into a new create request that replays the conversation from your own copy. In Python:

```python
reply = client.beta.messages.create(
    model="claude-opus-5-6", max_tokens=16000,
    system=SYSTEM, tools=TOOLS,
    messages=history + new_messages,  # new_messages includes the rejected result
    thread={"type": "create"},
    betas=["message-threads-2026-08-12"],
)
```

Here `history` is the conversation you stored, and `TOOLS` includes the wait tool. Keep this path reusable: the new thread can expire as well, and on some threads each request with a later result returns the error again.